A session in Claude Managed Agents (beta) is an instance of an agent running within an environment. The agent and the environment are separate resources, each created on its own beforehand, and the session holds a reference to both. A session also keeps the conversation history, so several interactions with the same session build on one another. Creating a session therefore comes after the agent and the environment already exist.